**Students in a market game ask about more than prices**

In a classroom stock market game on `claude-opus-5-5`, students ask for quotes, but also for company histories and overseas shares. The developer's price function covers only some of this and needs wording that tells Claude so.

This Claude API tool definition is a model of a good `description`:

```json
{
  "name": "get_stock_price",
  "description": "Retrieves the current stock price for a given ticker symbol. The ticker symbol must be a valid symbol for a publicly traded company on a major US stock exchange like NYSE or NASDAQ. The tool will return the latest trade price in USD. It should be used when the user asks about the current or most recent price of a specific stock. It will not provide any other information about the stock or company.",
  "input_schema": {
    "type": "object",
    "properties": {
      "ticker": {"type": "string", "description": "The stock ticker symbol, e.g. AAPL for Apple Inc."}
    },
    "required": ["ticker"]
  }
}
```

It sets the valid input (tickers on major US exchanges), the output (latest trade price in USD), the trigger (a specific stock's current or most recent price) and the limit (nothing else about the stock or company).